**Why to test a Claude Code skill in a fresh session**

Testing a skill in the same conversation where you wrote it gives misleading results, because the leftover authoring context hides whatever the written instructions fail to say. A more reliable check in Claude Code starts a new session for every run and uses several realistic prompts. Each prompt goes through twice, once with the skill available and once with it turned off, and the two outcomes are set side by side. This procedure is called a baseline comparison.